**Q: Why does Claude Tag need its own account in each of our tools, and what's the overall process?**

In every tool other than GitHub, Claude Tag works through an account that belongs to Claude. That lets you see what Claude did in the tool's logs and cut off its access without affecting anyone else's. GitHub is different because it uses the Claude GitHub App.

The process has four parts:

1. Give Claude an email address.
2. Add Claude to the tool as a member.
3. Sign in to the tool as Claude and create an API key.
4. Add that key as a connector on the Claude Tag admin page.

Finish one tool from start to end before moving to the next, and for each further tool begin again at step 2.